A developer who wants an agent grounded in MongoDB Atlas data, but does not want to run an agent loop or a sandbox, can leave both to Anthropic and host just the data path to the database. The application owns that connection, for example through pymongo in Python, while Anthropic hosts the loop and the sandbox. This division of work is Claude Managed Agents, abbreviated CMA, where "Managed" means Anthropic-hosted.